**A homemade size estimate runs low**

A tutoring platform on the Claude Messages API grades student code through async tools. Before each request, its developer estimates prompt size by adding up the visible text in `messages`. The estimate keeps falling short of what the requests actually contain.

Token counting is the better instrument. It supports async tools under the same rules as a Messages request, and its count covers items that a text tally overlooks:

* The wait tool
* The text that the API adds to results
* Any call that Claude still receives after a compaction summary

The developer should replace the tally with a token counting request built from the same tools and messages the app is about to send. That matters especially in long tutoring sessions that have been compacted while a grading job was running, because such a count includes calls carried past the summary.